Time to first visible output and time to first token (TTFT) can be far apart in a Claude API request that involves thinking. TTFT ends at the first token of any kind, thinking included. Time to first visible output ends at the first text or the start of a tool call, and when thinking comes first, that point is reached only after the thinking is done. The display setting for thinking does not change this ordering, so the gap can be many seconds.